**Q: When `/explore-data` hunts for natural segments, it considers categorical columns with up to 50 distinct values, correct?**

Not for segmentation discovery, where the range is 3-20 distinct values. The 3-50 range appears elsewhere in the `/explore-data` skill, where it recommends the best dimension columns for slicing data.

The skill, which is in the data analyst plugin of Anthropic's knowledge-work-plugins repository, identifies natural segments in four ways. It finds categorical columns with 3-20 distinct values. It compares the distributions of metrics, meaning quantitative columns such as revenue or duration, across the segment values. It looks for segments with significantly different behavior. It also tests whether each segment is homogeneous or contains sub-segments.